**I assumed the Day AI Connector only lets Claude read our CRM. Is it read-only?**

No. The Connector for Day AI, an AI-Native CRM listed in the Claude marketplace, includes tools for creating and updating CRM records. Three of them are named for the kind of record they handle: `create_or_update_person_organization` for people and organizations, `create_or_update_opportunity` for opportunities, and `create_or_update_pipeline_stage` for pipeline stages. A fourth tool, `analyze_before_create_or_update`, belongs to the same group. Reading tools such as `read_crm_schema` and `read_object_history` are in the Connector as well, so it covers both reading and writing.